**What sort of things does Claude's memory actually hold on to between conversations?**

Memory in the Claude apps keeps the everyday context that helps Claude work with you. That covers your role, projects and professional background, along with the people and places in your work and life. It also picks up how you like to communicate and work, your technical preferences and coding style, and the details of projects and work in progress. For instance, if you mention that a deadline moved, your next conversation already knows.

Anthropic applies safeguards to memory and runs evaluations on it to help keep users safe. Sensitive subjects such as health or politics aren't stored by default, and some items, such as government ID numbers, are never stored.